Helen adjusted a single sandbox option for the mobile team and left everything else out, expecting the company defaults to fill in. A later review shows that the team's other sandbox settings have disappeared.

The `sandbox` key is a special case in Claude apps gateway managed policies. A policy inherits keys it doesn't set from the `match: {}` catch-all, and keys such as `env` shallow-merge with the base. A `sandbox` block set in any policy other than `match: {}` does not merge: it replaces the catch-all's `sandbox` block whole.

To fix the mobile team's policy in `gateway.yaml`, Helen copies the rest of the catch-all's `sandbox` block into the team's block, alongside the option she changed. Policies that set no `sandbox` block still inherit the catch-all's version.